An engineer at a golf-course management vendor drafts a status note: "S3 logging done." Her basis is a list of `AssumeRole` calls in AWS CloudTrail, all from the expected account. A teammate replies by asking which objects were written or deleted yesterday.

The bucket serves a Claude Platform workspace with Enterprise Frontier Safeguards (EFS, in beta), and her check answers a narrower question. Opening **Event history** in `us-east-2`, even for a bucket in another region, shows who called `AssumeRole` into the IAM roles that setup created. Those calls should come from the Anthropic account in the setup file, `804820989669` for the Claude Console's files.

Recording reads, writes, and deletes of objects takes a further step, covered in Anthropic's guidance titled "Anthropic's calls in AWS CloudTrail." She amends the note: role callers verified, object-level logging still to set up.